Two AWS-based options are on the whiteboard at a ticketing company planning a seat-exchange assistant, and the developer wants to know how far the Terraform setup differs between them.

In the provider block of the Anthropic Terraform provider, which is in beta, both options take `aws_region` and `aws_account_id`. Claude Platform on AWS also takes `workspace_id`:

```hcl
provider "anthropic" {
  platform       = "aws"
  aws_region     = var.aws_region
  aws_account_id = var.aws_account_id
  workspace_id   = var.workspace_id
}
```

Claude Managed Agents on Amazon Bedrock takes the two AWS arguments with a different `platform` value:

```hcl
provider "anthropic" {
  platform       = "bedrock"
  aws_region     = var.aws_region
  aws_account_id = var.aws_account_id
}
```

Neither block carries `organization_id`. It is refused with `platform = "aws"`, as is `profile`, and it is left out on Bedrock. The Bedrock configuration is also limited to the provider's Amazon Bedrock types.